Suppose an analytics product calls Claude on behalf of the companies that use it, and each company is to cover that usage from its own Claude organization. Claude Platform's feature for this arrangement is Linked billing, currently in beta on the Claude API. Customers cannot connect right away, because the product's developer must first complete a one-time setup in the Claude Console that registers the product as an OAuth app.